Each time Patrick opens a new chat about his gym routine, he finds himself explaining his sore knee again, and he has begun pasting in a saved paragraph. This is Claude's default behavior: it doesn't save health information to memory, the feature that lets Claude remember context from conversations.

A setting called Include sensitive topics in memory changes this. If Patrick turns it on, Claude may remember health-related context from his conversations. If he leaves it off, the default stays in place. The same rule applies when he uses the health features in the Claude iOS app, which read Apple Health data with permission and are in beta, US only, on Pro, Max and Ultra plans. For the knee itself he should consult a licensed professional, since Claude is not a medical device and cannot provide medical guidance.